**Per-person records or API resale**

Two questions are worth answering before creating the record that a customer's Claude organization will be linked to. Does the product keep a separate profile for every individual person? Does the business resell API access? A yes to either one changes the profile to create. That record is the user profile, which Linked billing (in beta on the Claude API) uses to identify the customer whose organization pays for a request.